Nadia maintains her team's build pipeline, and she wants Claude's help with Preset tasks that have to run as commands inside an automated job, with no one clicking through a screen. The Claude marketplace has a plugin aimed at that kind of work, called Preset CLI Skills. According to its listing, it supplies Preset CLI skills for "explicit shell, scripting, and CI/CD workflows." CLI stands for command-line interface, and CI/CD refers to continuous integration and continuous delivery pipelines such as the one Nadia looks after. The workflows are driven by a command-line tool named `sup`. Since her job is a pipeline step made of commands, it falls under the CI/CD case that the listing names. She can find Preset CLI Skills among the plugins in the Claude marketplace and apply it to the work that goes through `sup`.